**ankra-ai-gateway**

The `ankra-ai-gateway` skill, part of the Ankra plugin for Claude, configures Ankra's AI Gateway. Its reach spans five services: Slack, Microsoft Teams, GitHub, GitLab and Bitbucket. Among the settings it covers are the Ask and Agent safety modes, which are set per connection, and the AI code review that runs on every pull request, which takes per-repository rules.